`/analyze-swap-curve` is a command in the LSEG Financial Analytics Plugin, a partner-built plugin kept in the anthropics/financial-services repository on GitHub. It builds the interest rate swap curve and analyzes it, lays government yields and inflation breakevens over that curve, and identifies curve trade opportunities. The command file describes it in one line:

```
description: Analyze the swap curve with government and inflation overlays to identify curve trade opportunities
```

It is one of eight workflows in the plugin that combine several LSEG tool calls into a single analysis.